**Q: C# uses `UserProfileIds` for the External Storage customer filter, so I typed `userProfileIds` in PHP. Is the casing really different per SDK?**

Yes. PHP spells it `userProfileIDs`, with a capital D. The filter narrows `GET /v1/organizations/external_storage`, the Admin API listing of buckets registered for Enterprise Frontier Safeguards (EFS), to particular customers. Over HTTP it is `user_profile_ids[]`, with up to 10 IDs. The name in each tool:

| Tool | Name |
| --- | --- |
| Python, TypeScript, Ruby | `user_profile_ids` |
| C# | `UserProfileIds` |
| Go | `UserProfileIDs` |
| PHP | `userProfileIDs` |
| Java | `.addUserProfileId()` |
| Rust | `.user_profile_ids()` |
| CLI | `--user-profile-id` |

C# ends in `Ids`, while Go and PHP end in `IDs`. Java and the CLI use the singular form.